Reduce latency, a Claude Platform guide recommended for developers using Claude Haiku 5.5, covers three moves for faster responses. The first is choosing a model and an effort level, the second is shaping the prompt, and the third is streaming the output. Claude Haiku 5.5 is rated Fastest in comparative latency within the current lineup, though actual latency depends on prompt length, output length, and thinking effort.